A user who wants brand application notes attached to every response from Claude can set `always-explain` to true. How firmly the guidelines are enforced is controlled by a second setting, `strictness`, whose values are strict, balanced and flexible. Both live in the file `.claude/brand-voice.local.md`, which is consulted regardless of where the brand guidelines were found. The skill that reads these settings is brand-voice-enforcement, part of the Brand Voice plugin that Tribe AI built for Claude Cowork.